Tomás is preparing a lunchtime talk for the HR department and needs to explain what changed in workplace AI between 2024 and 2025. He remembers colleagues chatting with an assistant, then engineers suddenly talking about handing off whole afternoons of tasks.

Anthropic's Claude Cowork deployment guide, "Deploying Claude across your organization," calls the trajectory fast and gives him a marker for each year. In 2024, it says, using AI at work meant interfacing with a chat window. In 2025, Claude Code put an agent at the command line, the text interface where developers type commands, and developers started delegating hours of work at a time.

For his talk, Tomás can set the two years side by side as Anthropic's account: a chat window in the first, and in the second an agent that developers gave hours of work to.